**Peer review: link list and screenshots for an MCP App submission**

A colleague checks a draft bound for the Claude Connectors Directory. The MCP App (a remote MCP server with interactive UI) opens links through the `ui/open-link` capability, and the team owns example.com and a native app. These are the draft's allowed link URIs:

```
https://example.com/dashboard?tab=reports
https://example.com:8443
myapp:
```

**Lines 1 and 2.** These name the same target. Only scheme and hostname are matched for an HTTPS origin, while paths, ports and query strings are ignored. Replace both with `https://example.com`.

**Missing hosts.** The app also links to `https://app.example.com` and `https://docs.example.com`. Listing the parent domain doesn't cover subdomains, so add each. Left out, those links would still open, but users would have to pass the **Open external link** confirmation first.

**Line 3.** The form is right for deep links into our own native app, where only the scheme is matched. Be aware that Claude Desktop doesn't open these links.

**Could we drop the list?** We could, as it is optional. Users would then see the prompt on every web link the connector opens.

Revised entries:

```
https://example.com
https://app.example.com
https://docs.example.com
myapp:
```

**Screenshots.** The folder holds two 800px PNGs that show the prompt, one GIF, and a mobile set. The carousel needs 3–5 PNG images, each at least 1000px wide, in any aspect ratio. Crop them to the app response and supply each prompt as separate text. Remove the GIF, since neither GIF nor video is accepted. The mobile set can go too, because one batch serves all surfaces.